An IT administrator runs Claude through several cloud platforms and notices that some files from her teams' AI workflows show no provenance label when checked. She wants to know whether something is broken.

Claude marks content in two ways: watermarks embedded in text, and Content Credentials, the signed C2PA metadata attached to files. Not every platform, feature or file type supports both. Supported models carry text watermarks on AWS, Google Cloud and Microsoft Foundry. Content Credentials are added when Claude creates a file, so they apply only where Claude's file generation is offered: the Claude apps and Claude Platform (API), including Claude Platform on AWS and Claude in Microsoft Foundry. The file type must also be supported, as PNG and JPEG are. Content produced where a marking type wasn't supported may have no detectable mark, which says nothing about whether Claude made it.